After a corporate launcher is set up for Claude Code, someone checking `ps` or Activity Monitor will notice that the background helpers have lost their familiar names. Nothing is being hidden, and the helpers are the same in every other respect. A launcher ends by calling `exec`, and that call reconstructs the argument list from which the names came. Claude Code doesn't depend on display names, since it recognizes its processes by the path of the binary. The two labels that disappear are `claude bg-pty-host` and `claude bg-spare`.